**Which bucket counts as the "Case bucket," and must it be on AWS?**

*We have several buckets connected for Enterprise Frontier Safeguards, and half our infrastructure runs on Google Cloud. Which one gets the cases?*

The Case bucket is whichever bucket you select under **Safety Case and Transcript storage**. Anthropic writes Safety Cases (requests to investigate a set of messages) and their Transcripts there. AWS isn't required: this beta feature works with Amazon S3 or Google Cloud Storage.

Paths differ between the two. In a Google Cloud Storage bucket created with the Terraform file from the Claude Console, every path starts with a folder named after your Anthropic organization ID:

```text
Amazon S3:             review-cases/
Google Cloud Storage:  <organization ID>/review-cases/
```